`resource` is a string attribute of `inferenceIdpOidc`, the OpenID Connect identity provider object in Claude Desktop on 3P (since version 2.7032.0). It names the access-token audience of the gateway or proxy, either as an https URL or as an AD FS relying-party identifier. Two conditions must both hold before it is used: `bearerTokenType` is set to `access_token`, and the identity provider supports RFC 8707. For Microsoft Entra ID, `resource` stays unset. After an administrator changes the value, users must sign in again.